The operations director of a freight company tells his colleagues that their AI trial in the dispatch office succeeded, so rolling it out everywhere should be routine. The finance lead is doubtful and asks how often companies actually get lasting results across the whole business.

One published figure speaks to her question. Accenture's Pulse of Change report, from July 2026, found that only 23% of C-suite leaders reported having achieved sustained, enterprise-wide impact with AI initiatives. Anthropic cited this number in its September 14, 2026 article "Deploying AI from pilot to production" to support its opening argument, which it states plainly: "A successful AI pilot doesn’t guarantee successful deployment to the rest of an organization." The 23% is Accenture's finding, and it reflects what C-suite leaders reported about their own organizations.